The client library that an e-bike retailer's developer wrote for managing staff Claude budgets keeps a separate throttle for each URL: 50 reads a minute here, 50 approvals a minute there. Under load it still gets **429 Too Many Requests**. The throttles count the wrong thing. The Spend Limits API for Claude Enterprise has one limit of **60 requests per minute** per organization, and all eight endpoints share it: the four for spend limits and the four for spend limit increase requests. Fifty calls to `GET /v1/organizations/spend_limits/effective` plus fifty approvals within a minute make one hundred against that allowance, and requests beyond it return 429. The library needs a single counter that covers every Spend Limits API call, and that counter must leave room for any other tool calling for the same organization.